Replacing earlier messages with a summary, at a time the application decides, works on the Google managed offering of Claude Models on Google Cloud across five model families. Claude Fable and Claude Mythos each qualify at versions 5.2, 5.1 and 5. Claude Opus qualifies at 5.6, 5.5, 5, 4.8, 4.7 and 4.6, Claude Sonnet at 5.6, 5.5, 5 and 4.6, and Claude Haiku at 5.5. The Messages API provides this as a beta called on-demand compaction.